**For an MCP completion request on a resource template, I assumed the ref type is `"ref/template"` with a `name`. Right?**

Neither part is right. The Model Context Protocol (MCP) 2026-07-28 schema defines `ResourceTemplateReference`, a reference to a resource or resource template definition, and its `type` is the literal `"ref/resource"`. It identifies the target by `uri`, not by name:

```ts
interface ResourceTemplateReference {
  type: "ref/resource";
  uri: string;
}
```

Both fields are required. The `uri` string holds either the URI of the resource or its URI template, so the same type covers both cases. A client can pass this object as the `ref` of a `completion/complete` request, which asks the server for completion options. The other allowed `ref` is `PromptReference`, which uses `"ref/prompt"` and a `name`.